**Running an EDR sensor in Claude Cowork (beta)**

Endpoint detection and response (EDR) support in Claude Cowork lets admins run their organization's EDR sensor inside the virtual machine (VM) on a user's computer. Activity in that VM then reports to the console the security team already uses. The capability applies to local sessions, where code runs in that isolated VM. It is in beta on macOS and Windows, and sessions in the cloud are not covered.